**Blocking a site after the conversation has started**

Suppose an agent keeps pulling results from `forum.example.com` and the developer wants that to stop without discarding the session. Domain restrictions in the Claude Managed Agents beta are not frozen at creation. Once the session is idle, the developer updates its tools with a `blocked_domains` list naming that host, or with a revised `allowed_domains` list, since one tool entry takes only one of the two. The change lasts for the remainder of the session, and each thread of a multiagent session adopts it at its next turn.